A Friday edit to a tool-lending library's assistant ended with a configuration that would not load. The volunteer developer had added this entry for the MCP tunnel proxy, part of MCP tunnels on Claude Platform (research preview):

```yaml
routes:
  loans: http://10.0.3.7:7000/api
```

The proxy rejected it at config load with `invalid upstream (must be scheme://host:port)`. The trailing `/api` is the cause, because an upstream value in `routes` may not include a path. The corrected entry stops at the port:

```yaml
routes:
  loans: http://10.0.3.7:7000
```

Each value must be exactly `scheme://host:port`, and the port is mandatory, so it has to survive the cleanup. Dropping the path from the route loses nothing for requests that carry it, since the proxy forwards the request path and query string to the upstream MCP server unchanged. The short key `loans` also requires `tunnel_domain` to be set.